A serial-fiction platform has Claude write each new chapter into a `save_chapter` tool while earlier chapters stay in the conversation. When a chapter arrives unfinished, the current code simply resends the identical request.

The tool streams its input with `eager_input_streaming: true`, so an interrupted response leaves a partial `tool_use` input that may still parse. The Claude API's `stop_reason` tells the client which remedy applies, and two values call for different changes:

- `max_tokens`: the response hit its output cap. The client runs no tool and retries with a higher `max_tokens`.
- `model_context_window_exceeded`: the client runs no tool and shortens the conversation, for instance by trimming older chapters from the messages.

In both cases the half-written chapter is never passed to `save_chapter`. That tool runs only when `stop_reason == "tool_use"`.